A scan for CVEs and security issues can be requested from Claude with the words "find security vulnerabilities in my repos". For a review of tech debt, the matching request is "assess this codebase for tech debt", which triggers continuous modernization analysis. Both are example prompts for the AWS Transform plugin in the Claude plugin marketplace.